A shell profile written two years ago still exports an Anthropic API key in every terminal that a bakery-ordering chatbot's developer opens. Today he added an admin token to the same session so he can register the bakery's own encryption key, and he assumes the newer credential wins.

It doesn't. When `ANTHROPIC_AUTH_TOKEN` and `ANTHROPIC_API_KEY` are both set, the SDK and the `ant` CLI send the API key. Setting up a customer-managed encryption key (CMEK) with the Claude Platform Admin API requires an access token with the `org:admin` scope, so he puts that token in the first variable and clears the second:

```bash
export ANTHROPIC_AUTH_TOKEN="<access-token>"
unset ANTHROPIC_API_KEY
```

After that, the Python SDK client needs no arguments for the create, validate and attach calls:

```python
client = anthropic.Anthropic()
```